**Q: A colleague told me Badger Maps for Claude is only about routes, with maybe a handful of tools. Is that accurate?**

It is not. The Badger Maps (Standard) listing in the Claude marketplace names 21 tools, and routes are just one of five areas they cover. Ten tools deal with accounts, such as `search_accounts` and `update_account`. Four deal with routes, such as `create_route`, and three with check-ins, such as `create_checkin`. The remaining four split evenly, with two for follow-ups (`list_future_followups` and `list_overdue_followups`) and two for users (`find_user` and `get_user_profile`). Accounts are the largest group, making up nearly half of the 21.